**Defining a project in Claude Desktop's managed configuration**

At a regional logistics company, Tomás had been emailing each dispatcher a block of project instructions to paste into Claude Desktop by hand, and the copies kept drifting apart. He wanted to write the project down once, in the configuration that he deploys.

The `managedProjects` key (Managed projects) fits this need. Claude Desktop added it in v20.10192.0 on 2026-12-29. It is an array of objects, and each object has four string fields: `id`, `name`, `description` and `instructions`. For plist or registry deployment, the MDM key is `managedProjects`. In JSON, which serves local-file or bootstrap remote configuration, it sits under `workspace`:

```json
{
  "workspace": {
    "managedProjects": [
      {
        "id": "dispatch",
        "name": "Dispatch desk",
        "description": "Daily routing questions",
        "instructions": "Answer briefly and list stops in order."
      }
    ]
  }
}
```